**How gateway pods on EKS get Amazon Bedrock credentials**

A Claude apps gateway pod that forwards Claude Code requests to Amazon Bedrock needs AWS credentials, and on Amazon EKS they don't come from the ECS roles. In the AWS example they come from an IAM role tied to the pod's Kubernetes service account. The role trusts the cluster's OIDC provider, limited to the subject `system:serviceaccount:claude-gateway:gateway`, and the service account carries the role ARN as an annotation. One command, `eksctl create iamserviceaccount`, builds the role, attaches its policies and adds that annotation. The mechanism is called IRSA, short for IAM Roles for Service Accounts.